`IP validation failed: <ip> is not a private address` is logged by the proxy of an MCP tunnel on Claude Platform (research preview) when the upstream MCP server's hostname resolves outside the RFC1918 private ranges (`10.0.0.0/8`, `172.16.0.0/12`, `192.168.0.0/16`). If that address is legitimate, add the narrowest CIDR that covers it to `upstream.allowed_ips` in the proxy config. Setting that list replaces the RFC1918 default, so also include any private ranges that your other upstream servers use.